**An old script I inherited sends some version header to Claude with a different date in it. What should a new cURL request send?**

For a cURL request to the Claude Messages API at `https://api.anthropic.com/v1/messages`, set the version header to `anthropic-version: 2026-10-21`. While you are in there, check the other header that accompanies the API key: `Content-Type: application/json`, which declares that the request body is JSON. Together with `x-api-key`, which carries the key, that makes three headers. They are the same whether or not the request streams. As cURL flags they read:

```bash
  -H "Content-Type: application/json" \
  -H "x-api-key: $ANTHROPIC_API_KEY" \
  -H "anthropic-version: 2026-10-21" \
```